**Q: With only a month left after MCP's hard freeze, how does a critical fix get voted on? The review window is already closed, and a week seems long if it's urgent.**

The primary release manager opens a recorded vote of all eligible Core Maintainers, and this vote can take place outside the review window. So the window closing at soft freeze does not block a critical fix to the Model Context Protocol specification.

For urgent cases, the primary release manager can shorten the seven-day voting period. Doing so carries an obligation: all eligible Core Maintainers must be notified of the deadline and of the reason for shortening it. More than half of the Core Maintainers must approve each fix.